An automation script at a ferry-timetable startup is about to gain a convenient step: on any failed apply, post the provider's debug output straight into the issue tracker. The output comes from running the Anthropic Terraform provider (`anthropics/anthropic`) like this:

```bash
TF_LOG_PROVIDER=DEBUG terraform apply 2> provider.log
```

Posting that file unread is unsafe. In the API requests and responses it logs, the provider does redact its own Claude Platform credentials and all fields that the schema marks as sensitive. A secret can nonetheless appear in a field the schema doesn't mark, or inside an error message.

The step therefore needs a check between writing the log and sharing it: someone looks through `provider.log` for secrets first, and only then attaches it to the issue.